When Claude acts on someone's behalf in their files, folders, and apps, that person should apply safe-working habits, such as checking what Claude plans and what it produces. Getting ready for this kind of work also means picking a working folder, setting up connectors, and choosing a permission mode. Together these steps make up the setup of Claude Cowork.